A `while` loop that resends the request the instant it fails was the quick fix chosen by an engineer evaluating a Claude API caption writer for a stock-photo site. The spurious failures from 429 errors annoyed him, and the loop took a minute to write.

Zero-delay retrying is worse than leaving the errors unretried. It multiplies cost invisibly, and it can turn one 429 into a torn-down batch.

The right policy for transient errors such as 429 and 529 in an eval harness has two parts. Back off with jitter: wait before trying again, and add a random variation to the wait. Cap the attempts, so that a request is tried only a limited number of times. He should also record the attempt count on each result row, which makes the retries visible in the data.